Mei runs engineering for a small online flower shop. Her team's connector shows an interactive basket inside Claude, and customers often ask to see it several times in one conversation. Her stopgap is a line of text on each basket: "Please use the lowest one on the page."

MCP App instance supersession replaces that note. It keeps only the newest copy of a widget active when Claude calls the widget's tool more than once in a conversation. The server mints an election key for each tool result, and the widget copies exchange those keys over the browser's `BroadcastChannel` API, so earlier instances disable themselves.

The pattern suits widgets that stand for a single piece of state, such as a shopping cart or a dashboard, where only the most recent instance should remain interactive. A customer's basket is that kind of widget.